An architecture-rendering studio's developer gets a forwarded email with four questions about the studio's own encryption key. Does it reach the floor plans people drop into chats and projects? The assistant inside their mail program? Stored copies of the data? The security posture attestations they comment on?

For Claude Enterprise with customer-managed encryption keys (CMEK), the first three answers are yes. Chat attachments and project attachments are encrypted with the studio's key. So are Office agents, Claude for Outlook among them. Backups and snapshots inherit the key.

The fourth answer is partial. On a Security posture attestation, the studio's key encrypts the comments and nothing else in the attestation. Her reply should list comments as covered and the remainder of each attestation as not covered, rather than giving attestations a single yes.